**New to this. After I POST a user profile to the Claude API, how do I know it worked, and which value is the ID I'm supposed to keep?**

A successful call to the beta Create User Profile endpoint (`POST /v1/user_profiles`) returns HTTP 200 with a JSON object whose `type` is `"user_profile"`. The value to keep is `id`. In Anthropic's example response it begins with `uprof_`; here are those two fields from it:

```json
{
  "id": "uprof_011CZkZCu8hGbp5mYRQgUmz9",
  "type": "user_profile"
}
```

That `id` is what your platform sends on requests it makes for this end customer. It is separate from `external_user_details.reference_id`, which holds your own reference for the customer, such as `user_12345`.